To see what calling a tool from sandbox code keeps out of Claude's context, one can run the same forty lookups both ways. Called from Python that Claude wrote, the sample tool `vehicle_route_get` sends back to the model only what the script prints. After setting `FROM_CODE = False`, the answer is unchanged while every one of the forty results enters the context. The comparison comes from `02_programmatic_tools.py`, in the Building blocks code-along of Anthropic's `anthropics/cwc-workshops` repository.

```bash
python 02_programmatic_tools.py
```